Whether a call in a Linked billing integration needs the feature's beta header depends on one thing: the presence of `billing_policy`. Picture an app that makes two Claude API requests, one with `billing_policy` and one without. The first requires the header, and the second does not. Because Linked billing is in beta on the Claude API, the first request must carry `user-profiles-billing-2026-10-01`.